A seed catalog runs each new product description through Claude and requires a call to a tagging function every time. The developer would also like to see Claude's reasoning ahead of the call, to learn why a plant was tagged as shade-tolerant.

On the Claude API, only one thinking mode allows forced tool use, which means requiring a call through `tool_choice`. Manual extended thinking (`thinking: {"type": "enabled"}`) supports just `auto` and `none`. Adaptive thinking, where Claude determines when and how much to think, accepts forced tool use:

```json
{"thinking": {"type": "adaptive"}}
```

Some models are exceptions, and the "Forcing tool use" documentation lists them, so the chosen model needs checking first.

Acceptance doesn't deliver the reasoning the developer hoped for. Where a forced call is accepted, it skips thinking: the response starts with the tool call and has no `thinking` block. The catalog's parser should therefore select blocks by `type`.